An equity-analysis dashboard has a "Build model" button. The Python developer behind it has already created an agent and an environment, and now needs the click handler to launch a run that produces a Costco valuation spreadsheet and refines it against written standards.

This is an outcome in Claude Managed Agents (beta): a description of the end result plus a rubric, the markdown criteria that a grader applies. Starting one can be done in two calls. The first creates a session for the existing agent and environment, and the second sends a `user.define_outcome` event to that session.

```python
session = client.beta.sessions.create(
    agent=agent.id,
    environment_id=environment.id,
    title="Financial analysis on Costco",
)

client.beta.sessions.events.send(
    session_id=session.id,
    events=[
        {
            "type": "user.define_outcome",
            "description": "Build a DCF model for Costco in .xlsx",
            "rubric": {"type": "text", "content": RUBRIC},
            "max_iterations": 5,
        }
    ],
)
```

Here `client` is an `Anthropic()` instance, and `RUBRIC` is a string holding the markdown rubric.